**If my dependency install fails, I want Claude Code to stop. My Setup hook exits non-zero and returns `continue` in its JSON, yet the run carries on. What am I missing?**

`Setup` hooks in Claude Code can't block. Execution continues on any exit code, so a failing install script won't halt the run. The JSON route doesn't work either: on every exit code, Claude Code discards a `Setup` hook's JSON output fields, such as `systemMessage`, `continue`, and `hookSpecificOutput.additionalContext`. This also means a `Setup` hook can't pass context to Claude through `additionalContext`. To see how the hook ended in a `-p` run, launch with `--output-format stream-json --verbose` and read the `hook_response` events.